Nayid Orozco, AI Solutions and Delivery Manager at the humanitarian organization Prosper Global, contrasted the organization's outlook on AI with that of its peers in an interview with Anthropic. Much of the humanitarian sector, Orozco said, is focused on its own use of AI. Prosper Global thinks the bigger prize lies in improving the performance of local and hyper-local actors, because, in Orozco's words, "that is where impact is actually made."